**Which contract terms apply to Enterprise Frontier Safeguards?**

*I'm filling in an internal tooling inventory. Does Enterprise Frontier Safeguards come with its own separate license, and where do its files end up?*

Record it as a beta feature that is available under your agreement with Anthropic. That agreement includes terms such as the Internal use only terms, the Commercial Terms of Service and the Service Specific Terms.

For the storage column, list your Case bucket. That is the bucket you select under **Safety Case and Transcript storage**. Anthropic writes two kinds of files there that are worth naming in your inventory: Safety Cases, which ask your team to investigate a set of messages, and Transcripts, which are readable copies of those messages.